**An unlisted caller asks for the removal identity**

Suppose a principal calls `sts:AssumeRole` on the transcripts or review role of a customer's Enterprise Frontier Safeguards (EFS) Amazon S3 bucket and sets `sts:SourceIdentity` to the role's removal identity. If its ARN isn't one of that role's named removal callers, the trust policy refuses the call. The refusal applies to every AWS principal (`"*"`) that meets both conditions, and it comes from the Deny statement `OnlyNamedRolesMayRemove`. That statement is visible in the Terraform copy published for review, whereas customers run only the file in the **Connect storage** dialog box.